`managed-agents-2026-04-01` is the beta header value for Claude Managed Agents, Anthropic's agent harness in beta. Raw HTTP requests to its endpoints must send it:

```
anthropic-beta: managed-agents-2026-04-01
```

The SDK sets this header for you, and so does the `ant` CLI. One exception applies: where the documentation page for the feature being called gives other header instructions, those instructions take precedence.